**Q: I'm not really a terminal person. What's the easiest way to get going with Claude Code?**

Use Claude Desktop, which is the recommended starting point. Download the app, sign in with your paid Claude plan, and open the "Code" tab. Claude Code is included in Claude Desktop, so you have nothing else to install and no install command to paste into a terminal.

A separate login isn't needed either, because Claude Code uses the account you already signed in with in Claude Desktop. Once the "Code" tab is open, start a new session and choose the folder of the repository you want to work on. The desktop quickstart in the Claude Code docs walks you through a first session.